Rebuilding a live workspace from scratch is off the table for a bird-song identification app, yet the team wants it under Terraform with everything else. The Anthropic Terraform provider can import the existing object and generate its resource block.

The developer looks up the import ID format on the resource's Terraform Registry reference page and adds an `import` block (these values are examples):

```hcl
import {
  to = anthropic_workspace.research
  id = "wrkspc_01AbCdEf23GhIj"
}
```

One command then writes the configuration:

```bash
terraform plan -generate-config-out=generated.tf
```

The file may need editing, depending on what was imported. Secrets and skill files can't be imported, and sensitive URLs come out as `null`, so any of these must be added in `generated.tf`. After that, `terraform plan` checks the result and `terraform apply` finishes the import.